A Go service answers dispatchers' questions for a trucking fleet, and conversations run through a whole shift. Its developer has noticed that the backend re-sends hours of chat to Claude with each new question. The Messages API has a beta feature for this, message threads, in which the server briefly stores the conversation and each follow-up request holds only what is new. In the Go SDK, `github.com/anthropics/anthropic-sdk-go/v2` v2.2.0 or later, a helper manages the thread. `NewThread` creates it, and `Send` delivers each turn:

```go
thread := client.Beta.Messages.NewThread(anthropic.BetaMessageThreadCreateParams{...})
thread.Send(ctx, anthropic.BetaMessageThreadSendParams{...})
```

Creation takes `BetaMessageThreadCreateParams`, while every turn takes a context and `BetaMessageThreadSendParams`. A thread expires 5 minutes after its last request, so quiet stretches in a shift will end it. The helper holds the full conversation in memory and replays it once when the API answers `thread_not_found`.